An agent that rewrites `system` after a few turns, swaps entries in `tools`, lowers top-level effort or thinking for easy steps, or lets a router choose the model per call is changing its Claude API configuration mid-conversation. Each of those moves clashes with message threads. The reason is that a thread, which saves later calls from re-uploading earlier messages, keeps part of the request fixed.